**Struct, address, union, message: four steps for a Go search result**

Retrieved text reaches a Claude API user message through a short chain in the Anthropic Go SDK. First, fill in the struct that describes the search result. Second, take its address. Third, wrap that pointer in the union type used for request content blocks. Fourth, give the union to `anthropic.NewUserMessage`. The wrapper is `anthropic.ContentBlockParamUnion`, and the field that receives the pointer is `OfSearchResult`.

```go
sr := anthropic.SearchResultBlockParam{
    Source:    "https://docs.example.com/limits",
    Title:     "Upload limits",
    Content:   []anthropic.TextBlockParam{{Text: "Each upload may contain one file."}},
    Citations: anthropic.CitationsConfigParam{Enabled: anthropic.Bool(true)},
}
wrapped := anthropic.ContentBlockParamUnion{OfSearchResult: &sr}
msg := anthropic.NewUserMessage(wrapped, anthropic.NewTextBlock("How many files fit in an upload?"))
```